**Q: How would I write a nightly drift check confirming that each Claude workspace has only the custom limits our infrastructure code declared?**

Read every workspace's limits through the workspace endpoint of the Rate Limits API (in the Anthropic Python SDK, the `client.organization.workspaces.rate_limits` resource) and diff them against the values your provisioning automation expects.

The default response suits this job. It contains overrides only, meaning limits stored on the workspace itself, and each value in it carries a `source` of:

```json
{"type": "workspace"}
```

Values that the workspace merely inherits from the organization are left out unless you pass `include_inherited=true`, so they won't clutter the comparison. Run the check with Admin API credentials, since a workspace key or any other key scoped to one workspace is not accepted.